A policy change and a modernization assessment, both shown on a real benefits app, make up a two-part demo of Claude Code, Anthropic's agentic coding tool. Before the demo comes a short introduction to the tool and to the real use cases that state and local governments are deploying it against, and after it comes an audience Q&A. Together these segments form Anthropic's webinar "Claude Code for State and Local Governments," which is available on demand.